Availability of turning off thinking, the Messages API option for answers with no up-front reasoning, is stable on the Claude API, Claude Platform on AWS, Amazon Bedrock, Amazon Bedrock (bedrock-runtime), Microsoft Foundry, and Claude Models on Google Cloud in both its Anthropic managed and Google managed forms. The feature is eligible for zero data retention (ZDR), with restrictions that apply to Covered Models. It works only on models that allow it.